`" ".join([...])` is the Python call that assembles the prompt for Anthropic's Acme Insurance support chatbot on the Claude API. It concatenates five constants with a space between each pair and stores the result in `TASK_SPECIFIC_INSTRUCTIONS`. The three `STATIC_` strings of company and product information lead, the sample conversations in `EXAMPLES` come next, and the conduct rules in `ADDITIONAL_GUARDRAILS` come last.

```python
TASK_SPECIFIC_INSTRUCTIONS = " ".join(
    [
        STATIC_GREETINGS_AND_GENERAL,
        STATIC_CAR_INSURANCE,
        STATIC_ELECTRIC_CAR_INSURANCE,
        EXAMPLES,
        ADDITIONAL_GUARDRAILS,
    ]
)
```